No cost basis calculation in TRES Finance should run without an explicit choice of strategy, and the organization needs one defined before calculating. To ensure this, a check runs automatically at two moments: when the user first asks for cost basis help and whenever the user wants a calculation. That check is Step 2 of the tres-cost-basis skill in the TRES Finance plugin for Claude Code, which calls it a "prerequisite gate".